No group chat reaches a Claude Code assistant through the iMessage plugin until the user opts it in, and opting in happens one group at a time. Each group is identified by its chat GUID, a string containing semicolons that a shell would treat as metacharacters, which is why it goes inside quotation marks. The command that turns a group on is `/imessage:access group add "iMessage;+;chat…"`, and the one that turns it off is `/imessage:access group rm`.